Picking a scope is within reach of anyone who has a role on your self-hosted Claude Managed Agents server, because the default lets such callers create both agents and vaults. With workload authorization grants (beta, per-agent OAuth tokens for protected MCP servers), the limit therefore sits elsewhere. If a rule covers more than a single agent, the other agents it covers get in too. The component that holds those rules and sets the limits is the authorization server.